Channels in Claude Code push events into a session from a chat app like Telegram or Discord, or from your own server. Claude runs on your machine, in the command-line interface (CLI). Setup means installing a channel plugin or building your own channel. Channels are best for reacting to external events, with CI failures and chat messages as typical cases.